Omar, a data analyst, checks the file size of a chart before handing it to his agent and assumes the number on disk is the number that counts against the 1MB message buffer. That estimate runs low.

The Claude Agent SDK base64-encodes images inside messages, and this text encoding makes them significantly larger. The Claude Cookbook gives a concrete case: a chart of about 200KB on disk grows to about 270KB or more once encoded, and message overhead comes on top. The growth is one reason image work can trigger buffer overflow errors against the default limit of 1,048,576 bytes.

Omar budgets for the encoded size instead. In the Python SDK he sets `max_buffer_size=10 * 1024 * 1024` in `ClaudeAgentOptions`, which lifts the buffer to 10MB so that encoded images fit without overflowing.